Before parsing a `resources/list` result, a Model Context Protocol (MCP) client needs to know what kind of result it has received. Under protocol version 2026-07-28, servers are obliged (MUST) to say so in every `ListResourcesResult`. Servers on earlier versions leave this information out, and in that case the client MUST assume the value `"complete"`. The field that carries this type indicator is `resultType`.